Hollis, who manages grants for a river cleanup group, told Claude that award letters live on the shared drive. Claude knows the location now, yet it can't open the letters.

Knowing a location and having access are separate things in Claude for Nonprofits. The map made by the `/where-things-live` skill in Claude Cowork tells Claude where a record is kept. A connector, the link between Claude and a tool, is what lets Claude open that record. Hollis should go through the map and connect each tool on it wherever a connector is available.

Connected tools also help with gaps. If Hollis isn't sure where some record is kept, such as last year's budget, he can say so, and Claude offers to look in the connected tools. He can return and update the map once he finds it.